**Walkthrough: a client restarts in the middle of a data export**

Consider a Claude Managed Agents (beta) session with async tools, where the agent can continue working while its tool calls run. The agent has a custom tool, one that the client executes, which exports a large table.

1. An `agent.custom_tool_use` event arrives on the open stream. The client checks that the call is allowed. Had the call needed confirmation, the client would send `user.tool_confirmation` before any result, because the reverse order gets a 400 error.
2. Before starting the export, the client writes the call's ID to storage that outlives the client process.
3. The export starts, and the client keeps reading the stream.
4. Several minutes pass with no event, and the stream ends without an error. The server can do this, and streams can also simply drop. The client reconnects to the session.
5. The export completes. The client saves the result in the same storage before sending anything.
6. The request carrying `user.custom_tool_result` fails with a 5xx status. A network error or a 429 would be treated the same way: the result has to be sent again.
7. The client process restarts before it can retry.
8. The new process reads its storage, finds the call's ID with a saved result, reconnects and sends that result.

The two records are what make step 8 possible. The ID shows that the export was already started, and the saved result means that the export needn't be repeated. The delay costs the call nothing, since a call keeps waiting until it has a result. Nor does the new process need to know whether the attempt in step 6 reached the server, because a second result has no effect on the call.